**Keeping developers out of a permission mode in Claude Code**

Three routes let a developer move away from the permission mode an organization chose as the Claude Code default: cycling with `Shift+Tab` mid-session, passing `--permission-mode`, or passing `--dangerously-skip-permissions`. All three work even when `permissions.defaultMode` comes from managed settings, since that key supplies a default and nothing more. Taking a mode off the table requires a managed key that blocks that specific mode. To shut off `bypassPermissions` mode, set `permissions.disableBypassPermissionsMode` to `"disable"`.